An online shop runs on AWS and has Claude write long product descriptions into a catalog tool. Merchandisers stare at a spinner until the description lands in one piece. The engineers haven't yet chosen how to reach Claude on Amazon's cloud and wonder whether a live preview narrows the choice.

It doesn't. Fine-grained tool streaming is available on all three offerings: Amazon Bedrock, Amazon Bedrock (bedrock-runtime) and Claude Platform on AWS. Its status is stable on each, and it works through the Messages API with every Claude model.

The feature skips the server's buffering and validation of tool input, which shortens the wait for the first fragment of a large parameter. To use it, the engineers set `eager_input_streaming` to `true` on the catalog tool and stream the request. The assembled input may be invalid JSON, so they guard the parse.